`sparsePaths` and `symlinkDirectories` are Claude Code worktree settings: the first lists directories to check out, and the second lists directories to symlink to the main repository's copy. Claude Code reads both from your starting directory before the git worktree is created. After creation, the session's working directory is the worktree root, not the subdirectory you launched from. Project settings then load from the worktree root's `.claude/settings.json`, which is the checked-out copy of the repository root's file. Put permission rules, hooks, and other settings needed inside worktrees in that root file.